How full should each quarter of a banking company profile be? Ownership %, recent M&A, developments and catalysts get 5-7 bullets in the fourth quadrant. Key Financials is either an 8-10 row table or a chart accompanied by 4-5 key metrics. Business & Positioning carries 6-8 bullets, and Company Overview carries 6-8 at minimum. These per-quadrant targets come from fsi-strip-profile, in the investment-banking plugin of Anthropic's anthropics/financial-services repository.